A pilot at an architecture practice has ended, and Gareth, the IT lead, wants to stop using the firm's own keys and buckets with Claude on Google Cloud's Agent Platform. He had planned to clear the regions one by one.

One request does it all, through the Claude API beta endpoint Update Google-Managed Project Data Controls, `POST /v1/organizations/providers/google/projects/{project_number}/data_controls`. Sending `cmek` with `type: "disabled"` turns the customer-managed encryption key control off and removes every region's key. Sending `storage` with `type: "disabled"` turns the customer-owned storage control off and removes every region's bucket.

```json
{
  "cmek": {"type": "disabled"},
  "storage": {"type": "disabled"}
}
```

Clearing regions individually wouldn't finish the job, because at least one region must keep a key or bucket while the matching control is on. Disabling covers all regions at once, so Gareth includes only the control he means to switch off fully; one left out of the body stays as it is.